Teams that run feature flags and experiments on GrowthBook, the open source feature flagging and experimentation platform, can connect Claude to it through an MCP server offered in the Claude marketplace. Anthropic has verified the identity of the developer behind it, Ryan Feigenbaum, so the listing appears in the Verified developer tier. The plugin is listed under the name Growthbook.